During refinement, a data engineering team agreed that one ticket is worth five points of effort and that another must be tackled ahead of the ticket currently above it. Their scrum master wants both changes made in Jira Cloud through the API.

The Jira API reference in the jira-api skill of Anthropic's claude-tag-plugins repository describes both. Story points are read with `GET` and set with `PUT` on `/rest/agile/1.0/issue/{idOrKey}/estimation`, which takes a `boardId` parameter. The PUT body gives the value as a quoted string:

```json
{"value": "5"}
```

Order is changed with `PUT /rest/agile/1.0/issue/rank`. This body ranks PROJ-2 before PROJ-1:

```json
{"issues": ["PROJ-2"], "rankBeforeIssue": "PROJ-1"}
```